The upgrade procedure for a Claude Enterprise MCP tunnel has five steps, and it is repeated for each install of the tunnel stack (the software deployed to run the tunnel):

1. Verify the release.
2. Rebuild any images that you built yourself.
3. Prepare the new release.
4. Apply the change.
5. Test the tunnel with a tool call.

Every file stays as it is until the release has passed verification in step 1.